**Q: I run srt on a Mac with a MITM proxy and our own CA. What do Go tools like `gh` and `terraform` need in order to verify TLS certificates?**

They need access to `com.apple.trustd.agent`, which Anthropic Sandbox Runtime (`srt`) allows in the macOS sandbox when you set `enableWeakerNetworkIsolation` to true. The option is a boolean and defaults to false.

Go programs such as `gh`, `gcloud`, `terraform` and `kubectl` need that access to verify TLS certificates when `httpProxyPort` is used with a MITM proxy and a custom CA.

The project's README attaches a security warning: enabling the option opens a potential data exfiltration vector through the trustd service.